**Where the browser returns after an MCP server sign-in in Claude Desktop**

When a user finishes signing in to an administrator-managed MCP server, the result has to reach Claude Desktop on the same device. It arrives at a loopback address on port `53280`, the default redirect URI `http://127.0.0.1:53280/callback`. The identity provider must know this URI: either it is registered on the administrator's OAuth client, or the authorization server allows it for clients that register themselves. A registration without the port, `http://127.0.0.1/callback`, works only when the provider accepts any loopback port. Bootstrap sign-in and gateway single sign-on don't share this registration and have their own loopback redirect URIs.